Service accounts and federation issuers or rules mark the line where one Claude API credential stops being enough in Terraform. A configuration whose organization resources are limited to workspaces (`anthropic_workspace`), workspace members (`anthropic_workspace_member`) and external keys (`anthropic_external_key`) stays on the covered side. Adding a service account or federation type crosses it. The credential with this limit in the beta `anthropics/anthropic` provider is the Admin API key, which reaches just those three of the main organization types.